# Worked example: every model fails in Claude Code behind a gateway

Priya's team routes Claude Code through an LLM gateway, a proxy that `ANTHROPIC_BASE_URL` points at. One morning her interactive CLI session shows:

```text
There's an issue with the selected model (claude-...). It may not exist or you may not have access to it. Run /model to pick a different model.
```

The message covers two cases: an unrecognized model name, or an account without access to it. She runs `/model` and picks another entry, which fails the same way. Her non-interactive (`-p`) script fails too, with the hint `Run --model`, and neither passing `--model` nor setting `ANTHROPIC_MODEL` helps.

She first considers a stale model ID, the cause when the wrong model keeps coming back in the CLI. The remedy there is to go through the places a model can be set, in priority order, and remove the old value. Her errors name the model she just chose, so this doesn't fit.

Two causes make all models fail. The first is an expired claude.ai login that can't be refreshed, which produced this error before v2.1.206 and is fixed on those versions with `/login`. Priya runs a later release, so she rules it out.

The second is tool search fields. By default, Claude Code sends `defer_loading` tool fields and `tool_reference` blocks, plus the `anthropic-beta` header that enables them. Before v2.1.304, tool search stayed off behind a gateway unless `ENABLE_TOOL_SEARCH` enabled it, and her team recently upgraded past that version. She asks the gateway's owner to check that both the gateway and its upstream accept those fields.